During a pilot, Liam is the first person at his firm to open the Claude Office add-in. He expected to be signed in automatically. Instead the automatic attempt failed, a sign-in window appeared, and signing in there worked. He asks whether the deployment is broken.

The debug command of Anthropic's claude-for-msft-365-install plugin lists this pattern, silent SSO (single sign-on with no prompt) failing and an interactive popup then working, as expected on first run. At that point a service principal does not yet exist in the tenant.

Once admin consent is granted, the silent path succeeds. Liam's administrator can generate the consent URL with `/claude-for-msft-365-install:consent` and pass it to a Global Admin to approve.